Whenever the incoming connection times out, an architecture firm's drawing-review agent quits mid-job. Its Python handler awaits the long-running work directly inside the request, so canceling the request cancels the work.

Anthropic's sample webhook handler for Claude Managed Agents (beta) self-hosted workers separates the two. It runs `run_queued_work()`, the coroutine that drains the work queue, as its own task, records it in a set named `inflight`, and awaits it through a shield:

```python
task = asyncio.create_task(run_queued_work())
inflight.add(task)
task.add_done_callback(inflight.discard)
try:
    await asyncio.shield(task)
except asyncio.CancelledError:
    return {"status": "shutting down"}, 503
return {"status": "ok"}, 200
```

A dropped or timed-out delivery then leaves the work item running. Canceling is the job of the handler's `shutdown()` function, which works from the `inflight` set. The done callback removes finished tasks from it.